**Q: If I put a big number in `max_tokens` for a request in my Claude Message Batch, will the reply be that long? And can I reuse one value for every model?**

The number is a ceiling, not a target. In the `params` of each request sent to the beta `POST /v1/messages/batches` endpoint, `max_tokens` is the maximum number of tokens to generate before stopping, and the model may stop before it reaches that maximum. A request with `"max_tokens": 4000` can come back with a far shorter reply.

Reusing one value needs care, because different models have different maximum values for `max_tokens`. Check the maximum for the model named in each request's `model` parameter before choosing the number.